**Everything in the Claude Enterprise MCP tunnel stack uses 443, right? So our MCP servers have to listen on 443 too?**

No, your MCP servers are the exception. The connections to Anthropic, to the registry and for cosign verification use 443 TCP, but the hop to your servers has no fixed port. That hop is made by `mcp-proxy`, the stack's proxy, which connects to your MCP servers at runtime using whichever ports and protocols you configured in your routes. To write the network rule, read each server's port and protocol from your routes and allow `mcp-proxy` to reach it there. A forward proxy doesn't carry this traffic, because only the stack's connections to Anthropic use one.